**Q: My Claude Security report has a hole in the finding numbers. The missing one was rejected as a false positive, I take it?**

Not necessarily. In the report written by the Claude Security plugin for Claude Code, each `F<n>` in a heading is that finding's `id` from `findings.json`, copied exactly. Findings arrive already in report order, so the plugin's report spec forbids renumbering, reordering or inventing an id. A gap in the numbering is a candidate the panel did not keep under that id. The report may call it rejected only when a complete panel refuted it. It must never call it rejected when `coverage.adversarialCasualties`, `coverage.preExisting` or `coverage.lostCandidates` names it, the last of these by candidate id.